Kick's listing in the Claude marketplace names four things that users can do once they connect to Kick: categorize their transactions, reconcile their books, post journal entries and run custom reports. According to the listing, this work can span all of a user's businesses or clients. Kick itself is presented there as an accounting ledger.